**Q: I've run plenty of retros. Am I right that Claude Whiteboards can cluster everyone's notes and also write up follow-ups per person?**

That's right. Anthropic's November 10, 2026 changelog describes a retro on Claude Whiteboards, the beta feature that puts a team and Claude on one shared board. Everyone on the team adds their own notes to the board. Claude can then group those notes by theme, and it can draft action items for each person. The team supplies the notes, and Claude's part is the thematic grouping and the drafting of each individual's action items.